The effort stopping rule in an eval-driven Claude cost-reduction search is short: stop inside the noise band. The noise band is the range of variation that the eval shows on its own between runs. The rule exists because every additional step down in Claude's effort saves less while variance grows, so the descent needs a defined end. Judging where a given effort level stands takes aggregate results over multiple eval runs, because failures at lower effort move from run to run and individual cases are not a reliable guide.